Students upload lab reports to a chemistry feedback tool, which sends each file to Claude Platform through the Anthropic SDK before asking Claude for comments. Some uploads seem to hang. The traces show the Messages API request, yet the upload step never appears.

The team has only OpenTelemetry API tracing, which does not capture other requests from the SDK, such as uploading files. Those requests are recorded by SDK tracing, whether it runs alone or combined with API tracing.

Adding it is a code change: register a tracer provider in the application that uses the Anthropic SDK. SDK tracing needs no permission. The team can leave API tracing in place, so it still gets what only the API side records, such as each model run within a request and server tools.